**Pre-flight checklist for a Security posture request**

Run through these checks before sending a first call for Security posture results, the Compliance API's evaluation of an organization's security controls. The Compliance API must already be enabled. The target is a request like this one:

```bash
curl --fail-with-body -sS \
  "https://api.anthropic.com/v1/compliance/organizations/91012d09-e48b-438e-a489-1bebfd8fa6f9/security_posture" \
  -H "x-api-key: $ANTHROPIC_COMPLIANCE_ACCESS_KEY" \
  -H "anthropic-version: 2026-10-21"
```

**Method and path.** The method is `GET` and the path is `/v1/compliance/organizations/{organization_id}/security_posture`. Nothing follows `security_posture`, because no subresource exists for one control or for a summary.

**Organization ID.** Copy the `uuid` of a linked organization from the List organizations endpoint. Any other value in that position produces a 404.

**Reach of the key.** Confirm which kind of Compliance Access Key is in the environment variable. A key for the parent organization may name any linked organization in the path. A key for a single organization may name that organization and no other.

**Version header.** Make sure that `anthropic-version` is sent. It is required, and leaving it out gets a 400. The request above uses `2026-10-21`.

**Query string.** Check that the URL has none. The endpoint accepts no query parameters and answers 400 to a request that carries any.

**Loop structure.** Plan one call per organization and no paging logic. A call reads exactly one organization, and the response is not paginated: the full `controls` array arrives at once and always holds at least one entry. Any filtering or summarizing happens in your own code after the response is received.